Stating exactly which tunnel stack an organization runs for MCP tunnels in Claude Enterprise comes down to a version and a set of digests. These values identify each release, so a team writing an upgrade ticket can name both the release it has and the one it is moving to. The place where Anthropic records the versions and digests of the Claude Enterprise tunnel stack is the reference named "Releases."